**Are there actions on Claude Platform on AWS that aren't tied to a workspace at all? I'm wondering what a workspace-scoped Allow can't reach.**

Two worth knowing are `CallWithBearerToken`, which a principal needs to authenticate with an API key, and `AssumeConsole`, which it needs to open the Claude Console. Neither binds to a workspace ARN (the Amazon Resource Name identifying one workspace). This statement therefore grants neither, despite the wildcard:

```json
{
  "Effect": "Allow",
  "Action": "aws-external-anthropic:*",
  "Resource": "arn:aws:aws-external-anthropic:us-west-2:123456789012:workspace/wrkspc_01AbCdEf23GhIj"
}
```

For API key use, add a separate `Allow` statement for `aws-external-anthropic:CallWithBearerToken` with `Resource: "*"`; a role using only AWS SigV4 signing doesn't need it. `AssumeConsole` should stay ungranted for a role limited to one workspace.